A logistics company runs a dispatch assistant that reaches an internal routing server inside its private network. The routing project has been retired, and the engineer wants Anthropic's path into that network closed now, with no waiting period.

If that path is an MCP tunnel on Claude Platform, archiving it does the job. MCP tunnels, a research preview feature, route traffic to MCP servers running in a private network. Archiving takes effect immediately: the tunnel stops accepting connections as soon as it is archived.

Rotating the tunnel token behaves differently. Rotation invalidates the current token but does not sever cloudflared connections that are already established.

To archive, an organization admin opens the **MCP tunnels** page in the Claude Console, selects the workspace holding the tunnel, opens the tunnel's row menu, and selects **Archive**. The action is permanent, so the engineer should first confirm that nothing else uses the tunnel.